**Version requirement for `load_test_mode`**

The `load_test_mode` block, which load tests a Claude apps gateway without calling a model provider, needs Claude Code v2.1.282 or later on the gateway server. A gateway on an earlier version refuses to start when it finds the key in `gateway.yaml`. That sets the order of operations: upgrade every replica first and add the block afterward. For a rollback, remove the block before returning to the older version.